An appliance maker's developer has three agents to build and wonders how much teamwork each needs: one reformats a product blurb, one answers owners' questions, and one leads the campaign specialists that marketing asked for.

Claude Managed Agents (beta) offers a roster (listed agents that a lead delegates to) and dynamic workflows (background runs of many agents in phases). The blurb agent is single-step and needs neither. The question-answering agent also needs neither while it answers one question at a time without fan-out. Should it start delegating a question's manual reading to copies of itself, it gets a roster with `workflows: {"type": "disabled"}`, written out because workflows are on by default on the `multiagent_20261001` type.

Marketing's requested team of specialists gets `workflows: {"type": "enabled"}` and a session budget, unless marketing has declined workflows or asked to keep the agent's cost down.